**Q: Where does code execution container time show up when I break Claude usage down by customer? I can't find it under any profile.**

Look at the row whose `user_profile_id` is null. When the Usage and Cost Analytics API groups results by `user_profile_id`, usage that's metered outside requests goes there, and container time for code execution is an example. Usage that named no user profile is reported under a null `user_profile_id` as well, so the null value doesn't single out container time.

If you're building per-customer reports for Linked billing (in the Claude Platform OAuth beta), keep that row as its own unattributed line so the usage in it isn't lost.